The `organization` target of the Claude API's Remove Plugin Installation Setting endpoint deletes the organization-wide installation setting of an organization-owned Plugin:

```
DELETE /v1/organizations/plugins/{plugin_id}/installation_settings/organization
```

After the removal, the Plugin goes back to the default installation setting of its marketplace. Settings that individual RBAC Groups hold for the same Plugin are not touched and stay in place. The endpoint is part of the Plugins API, which is offered to Claude Enterprise organizations only.